**How a single request, a workflow, and an agent differ**

A single request, a workflow, and an agent on Claude Platform differ in who decides what happens after Claude answers.

- With a single request, nothing happens next, and Claude's answer is the result.
- In a workflow, the developer's code decides. It sends the next request, following an order written ahead of time.
- With an agent, Claude decides. It chooses each next step and which tools to use.